**How to turn on the Compliance API in Claude Console**

Anthropic's changelog announced that the Compliance API is self-serve and generally available. Self-serve means that an admin enables it directly in Claude Console, with no request to the organization's Anthropic account team. These steps apply to admins of eligible standalone Claude API organizations and eligible Claude Platform on AWS organizations.

1. **Confirm your role and organization.** You need to be an admin, and the organization needs to be one of the eligible kinds named above.
2. **Know what the switch does.** Enabling the Compliance API takes effect right away. The same action also turns on audit logging, so one change in Claude Console starts both.
3. **Turn it on.** Open the Compliance page in Claude Console and turn on the Compliance API switch.
4. **Create a key afterwards.** On the Claude API, create a new Admin API key once the Compliance API is on.

The order of the last two steps matters because access depends on when a key was made. Only keys created after the Compliance API is on can read the Activity Feed. An Admin API key that the organization already had before step 3 cannot read it, and neither can a key created in preparation shortly before the switch was turned on. An admin who made the key first needs to create another one after enabling the Compliance API.